# Troubleshooting: a background task is reported as stopped after a resume

**Applies to:** TypeScript Agent SDK apps that handle `SDKTaskNotificationMessage`, the `system` message with subtype `task_notification` that announces the end of a background task (a `run_in_background` Bash command, a Monitor watch or a background subagent).

**Symptom:** After a Claude Code process resumes, the app receives a notification with `status` of `"stopped"` or `"failed"` rather than `"completed"` for a task that an earlier process started.

**Diagnosis:** Read the optional `reason` field, available in Agent SDK v0.3.273 or later. It explains why the resumed process closed a task left over from an earlier one.

| `reason` | Meaning | `status` |
| :- | :- | :- |
| `worker_restart` | The process running the task restarted in a Remote Control session or a cloud session, self-hosted runners included | `"stopped"` |
| `unfinished_at_resume` | Nothing in the resumed transcript records that the task ended | `"stopped"` or `"failed"` |

The `unfinished_at_resume` value needs Agent SDK v0.3.337 or later.

**Finding out what kind of task it was:** With `unfinished_at_resume`, look at `task_type`. A subagent has `"local_agent"` and a workflow has `"local_workflow"`. A Bash command or a Monitor watch has no `task_type` at all.

```typescript
function explain(n: SDKTaskNotificationMessage): string {
  if (n.reason === "worker_restart") return "Worker process restarted";
  if (n.reason === "unfinished_at_resume") {
    return `No recorded end: ${n.task_type ?? "Bash command or Monitor watch"}`;
  }
  return n.status;
}
```

**Related check:** To tell whether a whole turn was a task-notification turn, test `origin.kind === "task-notification"` on the turn's `SDKResultMessage`. The `origin.subkind` field then shows what raised the notification.